**Where to send a request to enumerate Managed Agents sessions on Bedrock**

A developer running Claude Managed Agents through Amazon Bedrock who wants to see existing sessions builds the hostname from the AWS region first: `bedrock.`, then the region, then `.amazonaws.com`. The path `/anthropic/v1/sessions` follows, and the HTTP method is GET. With the region held in the shell variable `$AWS_REGION`, the target reads:

```
https://bedrock.$AWS_REGION.amazonaws.com/anthropic/v1/sessions
```

This GET request is the List Sessions (Amazon Bedrock) operation, part of the beta Claude API for Managed Agents.